Who needs to be on the call? A developer at a pizza-delivery franchise is scheduling the swap of an aging credential on Claude's link to the order-history server, and she isn't sure whom to invite or how to order the steps.

For a Claude Enterprise MCP tunnel, the invitation should include an Owner or Primary Owner. That person opens the tunnel's page through **Organization settings > Tunnels** in claude.ai (https://claude.ai/admin-settings/tunnels). Every connect token and certificate authority (CA) on the page has a three-dot menu, and **Revoke** is inside it.

A tunnel can hold more than one connect token and more than one CA, so old and new can overlap. The agenda has two steps in a fixed order:

1. The developer deploys the new credential.
2. The Owner then selects **Revoke** on the old one.